# Design note: a job that collects Plugin installation settings

The job walks a Claude Enterprise organization's own Plugins and records who each one is for. It calls List Plugin Installation Settings in the Claude API's Plugins API, `GET /v1/organizations/plugins/{plugin_id}/installation_settings`, once or more per Plugin. The Plugins API is unavailable to Claude Platform (Claude Console) organizations and to organizations with HIPAA readiness enabled.

**Request budget.** The endpoint allows 300 requests per minute, counted against the organization the key was created in, or against the parent organization when the key has none of its own. All Plugins API `GET` and validation requests draw on that same allowance, so the job has to leave room for other tools that read Plugins.

**Page size.** `limit` defaults to 20 and accepts 1 to 100. The job sets 100 to spend fewer requests. Each response has a `data` array and a `next_page` value that is a string or null. The job sends a string back as the `page` parameter, which holds up to 2048 characters, and stops at null.

**Order.** Settings arrive most recently created first, so the newest ones are on the first page.

**Filtering.** A report that concerns only RBAC Groups sets `target_type=rbac_group`. A check of the organization-wide setting uses `target_type=organization`. The parameter is optional.

**Headers.** The job skips the optional `anthropic-beta: ce-plugins-2026-09-01` header, which obliges it to send `anthropic-version`:

```bash
curl -G https://api.anthropic.com/v1/organizations/plugins/$PLUGIN_ID/installation_settings \
    -d limit=100 \
    -d target_type=rbac_group \
    -H 'anthropic-version: 2026-10-21' \
    -H "Authorization: Bearer $ANTHROPIC_API_KEY"
```